Covering the whole team that a customer needs for an AI deployment was Anthropic's stated aim when it added three role-based credentials on July 23, 2026. Claude Certified Architect: Foundations already existed. The additions were an Associate credential and a Developer credential at the Foundations level (Claude Certified Associate: Foundations and Claude Certified Developer: Foundations), plus Claude Certified Architect: Professional. Together the four make up the expanded Claude Certification Program.